**What tends to go wrong with MCP tools once you self-host Claude Managed Agents? I'd like to know before we go live.**

Plan for two pitfalls. One is result size: an MCP tool result over the 8 MiB limit is refused, and the model reads an error in place of the result. Keep what your MCP tools return within that limit.

The other is connection failures. Some failed MCP connections aren't retried on a self-hosted server, so a session can be left without the tools that it should have. Getting the missing MCP tools back might take a new session, so waiting in the current one may not help.